Tokens from a ski resort's staff identity server say `"iss": "https://auth.resort.lan:9443"`. The developer of the lift-status chatbot assumes that the server must be renamed and exposed publicly before the bot can use those tokens for Claude API access.

Workload Identity Federation (WIF), which exchanges such JWTs for short-lived Anthropic tokens, doesn't always fetch the registered `issuer_url`. It never does in the `explicit_url` and `inline` JSON Web Key Set (JWKS) modes, or in `discovery` mode when `jwks.discovery_base` is set. In those cases Anthropic only compares the URL with the JWT's `iss` claim as a string, so an internal hostname and a non-standard port are fine.

The resort can register its internal issuer unchanged, use `explicit_url` mode, and publish the keys at a `jwks.url`. That URL is fetched, so it needs `https`, port `443` and a public DNS hostname. The `iss` value must equal `issuer_url` exactly, trailing slash included.